**New Claude Code cloud sessions hang or time out during setup**

A new Claude Code cloud session may sit at the setup script step without progressing, or end in a generic container error while the script is still unfinished. The probable explanation is duration. Building the environment cache is allowed about five minutes, and a setup script that runs longer goes over that time budget. Cut the script down so that it completes in less than five minutes reliably, not just on a fast run.